A team that wants every design drift review in Claude Cowork to apply its own severity thresholds, allowed exceptions, component-to-code mapping and comment tone can capture them in a few minutes of conversation. Wait until the report is one you would actually post on a PR, then tell Claude: "Make what we've done in this task so far into a skill called /drift-review." Check the result and confirm it is saved, saving it yourself if Claude has not. From then on `/drift-review` runs with those standards.